**One writable directory for code in a Claude Desktop chat**

Code run from Chat in Claude Desktop on third-party (3P) can write conversation data to the scratch directory alone. Attachments, the memory being used, app-bundled reference material, and the chat's transcript and saved tool results (connector results, for example) are readable but not writable, as are project folders for a chat inside a project. Working directories and transcripts of other sessions are hidden, along with all other user folders. Text from other chats and tasks can appear anyway if Claude read it into this conversation. These are the boundaries of the advanced file analysis sandbox.